The "AI Integration" guide is a use-case document in the Zoom plugin for Claude, a partner-built plugin in Anthropic's knowledge-work-plugins GitHub repository. It sits under the plugin's general skill, at `partner-built/zoom-plugin/skills/general/use-cases/ai-integration.md`. The guide explains how to build real-time AI features for Zoom meetings by connecting AI/ML capabilities to real-time media streams. Its overview names four applications: live transcription, sentiment analysis, meeting summarization and intelligent automation.